An expired Microsoft Entra ID token stays expired in the `ant` CLI, because the CLI has no refresh step for it on Claude in Microsoft Foundry. Users who choose Entra ID over an API key therefore fetch a new access token themselves each time the old one runs out. The same command serves for the first setup and for every renewal, writing the token to `ANTHROPIC_FOUNDRY_AUTH_TOKEN`:

```sh
export ANTHROPIC_FOUNDRY_AUTH_TOKEN="$(az account get-access-token --resource https://ai.azure.com --query accessToken -o tsv)"
```